The #2 and #3 contributors to one database company's repository were AI agents as of August 2026. They were purpose-built to fix flaky tests and to find gaps in test coverage, and the repository was ClickHouse's. Alexey Milovidov, the company's co-founder and CTO, reported that almost every SDLC (software development lifecycle) stage there had become an autonomous loop. Anthropic's "Claude Code guide for startups" adds that another family of agents takes care of operations, with Claude Code used to create and refine those agents.